All Claude traffic for a parking-payment app leaves from a dozen servers with fixed addresses. Its operations engineer reasons that a key used from anywhere else is almost certainly a stolen one, and wants such calls turned away automatically.

IP allowlisting in the Claude Console does this. It arrived in beta on November 5, 2026, as an organization-level list. Requests to covered services from addresses that were not on the list were refused, which limits where a leaked API key can be used.

The list accepted IPv4 and IPv6 addresses or CIDR ranges (a notation for a block of addresses), up to 1,000 per organization. The engineer adds the servers individually or as ranges, along with any other machine that legitimately calls Claude, since unlisted addresses are refused too. The protection applies to covered services, so she should confirm which services those are.